To save effort, a freelance illustrator thinks of pointing Claude at his entire home folder, although he only wants help with one folder of commissions.

In Claude Desktop, the Filesystem Server, a local Model Context Protocol (MCP) server, takes its allowed directories from the `args` array in `claude_desktop_config.json`. The arguments after the package name are the directories it may access, and he can change them or add more. On macOS:

```json
"args": [
  "-y",
  "@modelcontextprotocol/server-filesystem@2.4.1",
  "/Users/username/Desktop/Commissions"
]
```

Here `username` stands for his actual computer username. The narrower list is the better choice, because the server runs with his user account's permissions and can perform any file operation that he can perform manually. He should grant access only to directories that he is comfortable with Claude both reading and modifying.